**Choosing what to handle in the Claude Agent SDK stream**

Start from what the application has to show. If it needs just the final answer with its cost and outcome, handling `ResultMessage` is sufficient. If it reports progress turn by turn, naming the tools that Claude called, it should handle `AssistantMessage`. For output that appears live, it must first enable partial messages, through `includePartialMessages` in the TypeScript Claude Agent SDK or `include_partial_messages` in the Python one, and then read the `StreamEvent` messages that result.